Focused instructions, runs that end after one pass, and corrections that carry across every agent are the results of three design choices: a single job per agent, a schedule for each working agent, and memory shared among them all. Anthropic Japan sales rep Shahboz Ibragimov wrote in October 2026 that this design accounts for most of what keeps his agents efficient. The fleet he built this way on Claude Managed Agents is named the Nakama.